A trademark triage tagged `[PROVISIONAL — configure your profile for tailored output]` was run on generic defaults: US jurisdiction, middle risk appetite, lawyer role and no playbook. A user gets this by saying "provisional" when the practice profile still holds `[PLACEHOLDER]` or `[Your Company Name]`. The alternative is to spend 2 minutes configuring the profile with `/ip-legal:cold-start-interview`. Both options are offered by the `clearance` skill in the `ip-legal` plugin of Anthropic's anthropics/claude-for-legal repository.